Chat on the web, the Chat tab in Claude Desktop, Cowork, and Claude Code can all offer the same plugin skills and commands. For Claude Code there is a condition: the session must be signed in with the same Claude account that holds the plugin. The plugin gets onto that account when the user selects it in Claude's directory and clicks "Add."